**My agent can't print its workflow after a long session. Why?**

*Long Claude Managed Agents session, dynamic workflow finished fine. When I asked the agent to print the workflow it started the run with, it no longer had it. How does it lose something it wrote?*

Check the session's primary thread for an `agent.thread_context_compacted` event. In Claude Managed Agents (beta), the agent reproduces a dynamic workflow from its own context, and after that compaction event on the primary thread the workflow may be gone from it. The loss is possible, not certain.

The API has no copy for you to fetch, and rerunning gives a new workflow. What remains is the run's `workflow_run.created` event, each thread's first input, and the `system` of any agent the workflow defined.